Crew planners at a ferry operator mark individual Claude chats with a route code, and the finance developer has been copying those codes into a spreadsheet by hand. Claude Platform's usage and cost reports (beta, header `analytics-usage-cost-2026-08-24`) can include tags that members put on chats and sessions. Take the group-by or filter form for project tags and write `claude_apps` where `claude_project` stood:

```
tags[claude_apps][route][]=north-line
group_by[]=tags.claude_apps[route]
```

The first line filters, and the second returns one row for each value of the tag. In an SDK or the `ant` CLI, the `tags` filter (`--tags` in the CLI, `Tags` in C# and Go) nests keys and their values under `claude_apps`, spelled `claudeApps` in Java and PHP and `ClaudeApps` in C# and Go. A filter's keys and values become part of the URL, so `route` and `north-line` can appear in request logs.